**Testing whether an instruction carries over between Claude chats**

To find out whether a direction given in one Claude conversation reaches another, repeat the same question in a brand-new, empty chat and compare the answers. One preparation comes first, and its timing matters: before the opening message is sent, memory should be turned off for that chat alone, if it is on. Steps for this per-chat memory control are in the Help Center.